A marketed product might enter a clinical trial in a new formulation or package, or be used differently from its approved form. It might be given for an indication that has not been approved, or be studied to gain further information about a use that already has approval. In each case the product, despite its marketing authorization, counts as a study intervention under Section 6 of the NIH/FDA protocol template included in Anthropic's Clinical Trial Protocol skill.